**Telling a customer "in a few days" keeps things flexible, so I figure the customer-support plugin is fine with that phrasing. Correct?**

No, that phrase is the skill's own example of what to avoid. The `/draft-response` skill, which drafts customer-facing replies in Anthropic's customer-support plugin (anthropics/knowledge-work-plugins), tells Claude to include specific dates and times, not relative terms. Its illustration is "by Friday January 24" in place of "in a few days". The rule fits one of the skill's core principles, "Be specific," which asks for concrete details, timelines and names and warns against vague language.